**Set a 60-second `timeout`, got the error minutes later**

*My client is `new Anthropic({ timeout: 60 * 1000 })` from the Anthropic TypeScript SDK. I expected an exception at the one-minute mark, but it came much later. Why, and what class is it?*

The first timeout doesn't throw. When an attempt runs past `timeout`, the SDK retries the request, twice by default. Three attempts of up to 60 seconds each, plus the waits between them, account for the delay.

Only when the final attempt also times out does the SDK throw `APIConnectionTimeoutError`. That class extends `APIConnectionError`, so a handler for connection errors catches it as well. To fail after a single attempt, turn retries off:

```typescript
const client = new Anthropic({ timeout: 60 * 1000, maxRetries: 0 });
```